Halfway through configuring a legal plugin, a restaurant group's HR director is called into a meeting. She has answered many questions and does not want to repeat them tomorrow. The setup interview of the employment-legal plugin, from the anthropics/claude-for-legal repository, lets her stop. She can say "pause", "stop", or "let me come back to this", and the `cold-start-interview` skill tells Claude to save her progress.

To resume, she runs the same command later:

```
/employment-legal:cold-start-interview
```

When setup finds a paused configuration, Claude is to greet her: "Welcome back. You paused at [section]. Your earlier answers are saved. Pick up where we left off, or start over?" The skill also tells Claude not to re-ask questions she has already answered.